`asAgentMessage()` gives typed access to an agent message event from a Claude Managed Agents session in the Anthropic Java SDK's beta API. It follows a check with `isAgentMessage()`. The message's `content()` holds blocks, and each block's `text()` yields a text block only when one is present, which is why the code uses `ifPresent`. Calling `text()` again on that text block returns the string to print.

```java
if (event.isAgentMessage()) {
    event.asAgentMessage().content().forEach(block -> block.text().ifPresent(textBlock -> System.out.print(textBlock.text())));
}
```